**I just use Claude in the browser at claude.ai, no coding. What do I have to configure to get the document Skills working?**

Nothing. On claude.ai, Anthropic's pre-built Agent Skills, which cover PowerPoint, Excel, Word and PDF tasks, are active when you create documents, and Claude uses them without any setup on your part. An Agent Skill is a package of instructions and resources that Claude draws on automatically when it fits your request.

claude.ai supports custom Skills too, meaning ones you write yourself. Those do take a step: you upload them as zip files, and they are available on Pro, Max, Ultra, Team and Enterprise plans with code execution enabled.